**I set `clear_tool_uses_20250919` to get compaction. Right type?**

*A teammate told me the `clear_*` values are how you compact a conversation on the Claude API.*

Your teammate has mixed up two features. `clear_tool_uses_20250919` and `clear_thinking_20251015` are context editing strategies, and neither is a compaction type. They remove old tool results and thinking blocks, respectively. Compaction summarizes, and it has its own identifiers:

| Feature | Type | Beta |
|---|---|---|
| Context editing | `clear_tool_uses_20250919`, `clear_thinking_20251015` | `context-management-2025-06-27` |
| Compaction | `compact_20260112` | `compact-2026-01-12` |

If a summary is what you're after, use `compact_20260112` with beta `compact-2026-01-12`. The `clear_*` strategies suit the case where stale content can be dropped outright.